The New Relic plugin appears in the Claude plugin marketplace at claude.com/marketplace/plugins/newrelic. Its listing describes it as "New Relic observability intelligence for Claude Code." According to that description, the plugin is used from the terminal, and the information it works with is New Relic telemetry data.